**Giving different teams different access in Claude**

An organization may want Engineering to have Claude Code and Fast Mode while Marketing gets Cowork and web search. It may also want to hand billing or user management to particular people, or control which groups reach which connectors. One uniform set of permissions for all members can't express these differences. On Claude Enterprise plans, the mechanism that handles both team-level access and delegated administration is called role-based permissions.